**I passed a short commit hash as `ref` to the marketplace repo validator and got `valid: false` instead of a 400. Why wasn't it either accepted or rejected?**

Validate Plugin Marketplace Repository (`POST /v1/organizations/plugin_marketplaces/validate_repository`, Plugins API, Claude Enterprise only) recognizes a commit only by its 40-character SHA. Any other well-formed value, your short hash included, is read as a branch name. If the repository has no such branch, the response is a report with `valid: false`, not a 400. Send the full SHA to validate a commit.

The 400 is for a malformed `ref`: an empty string, a value longer than 255 characters, a value containing `..`, or one with a character outside ASCII letters, digits, `.`, `_`, `-`, `+` and `/`.